Each time a musician leaves a mastering session, the app fires one more request to the Claude Messages API just to say that the unfinished track was abandoned. The developer wonders whether that request is needed.

The app uses async tools, in which the mastering call has a `running` result until a later `tool_result` ends it. When the application has stopped work on the conversation, no request is needed. Adding the `failed` result to the stored `messages` is enough, and it takes effect the next time the conversation is sent.

Timing differs when the musician cancels one track and keeps chatting. The `failed` result then goes in the next request. One exception applies: if Claude's last response has a server tool call or an MCP connector call with no result, the separate async-tool rules for requests with server tools decide what to send. Either way, the app stops the mastering job in its own code.